Why does `new` work for some Anthropic PHP SDK clients and not for others? Constructor visibility differs between them. PHP code may write `new Client()` for the Claude API and `new MantleClient(awsRegion: 'us-east-1')` for Amazon Bedrock. The Google Vertex AI and Microsoft Foundry classes, `Vertex\Client` and `Foundry\Client`, have private constructors, so an instance has to come from their static method `fromEnvironment()`.

```php
use Anthropic\Vertex;

// new is not possible here: the constructor is private
$client = Vertex\Client::fromEnvironment(
    region: 'global',
    projectId: 'my-project-id',
);
```